A field ecologist wants to find out whether something he told Claude in one conversation carries into the next. He wants a fair test in which memory plays no part, but he doesn't want to give up memory everywhere.

Claude allows memory to be turned off for a single chat only. The order of steps matters: he starts a new chat and, before sending the first message, turns memory off for that chat if it is on. The Help Center explains how. He should see an empty chat with none of his earlier messages, and he then asks the same question as before. An instruction that he only typed into another chat likely won't be followed here. One that he saved in Settings as a standing instruction should be.